A developer who maintains a contract-renewal reminder tool searches the settings of Claude in Microsoft Foundry for a switch that stops prompts from being stored. A colleague building a nurse-staffing product on the same platform wonders aloud whether patient data can go there at all.

For the first developer, the arrangement is legacy zero data retention (Legacy ZDR), which keeps prompts and responses from being stored at rest after the response returns, except to comply with law or combat misuse. On Claude in Microsoft Foundry it is available to eligible customers, on request, and subject to Anthropic's approval, so the step is to ask for it and wait for a decision. For the colleague, Claude in Microsoft Foundry is an eligible service for HIPAA readiness on the condition that the HIPAA readiness requirements for Microsoft Foundry are met.